**When a new async result can simply be added**

No block needs replacing when the last `user` message has no result yet for a given call. Consider an application using async tools on the Claude Messages API, which deliver slow results later. It dropped a response that `max_tokens` cut off in the middle of a tool call, and now an earlier call has new output. The new `tool_result` block goes into that last `user` message, whether it reports that the work is still running or gives the final outcome. A message allows one result per call, and this call has none there.